**Q: Python, Go or TypeScript for a self-hosted worker: which of them makes me install extra system tools?**

Only TypeScript does. For self-hosted Claude Managed Agents (beta), the TypeScript SDK worker needs `unzip` and `tar` on the `PATH`, and it requires Node.js 22 or later. The Python and Go SDK workers need no additional binaries, because they use their standard libraries for archive extraction.

A quick check on a host meant for the TypeScript worker:

```bash
command -v unzip tar
node --version
```

All three languages share the base requirement of a Linux or macOS host with `/bin/bash` at that exact path. Attaching memory stores adds further requirements.